**A session that retries for hours without an error**

Hours can pass with no visible error when a session in a Claude Code self-hosted environment (public beta, Team and Enterprise plans) has no network path to its model provider, because Claude Code can go on retrying for that long. This affects runners configured to send model requests to Amazon Bedrock or to Google Cloud's Agent Platform. Prevent it while preparing the cloud account by allowing the chosen provider's endpoints through your egress rules.